A technical writer asks Claude Code to hand a long summary of a legacy codebase to a helper while he keeps working on an outline. His train enters a tunnel, the connection drops, and he wonders whether the helper's half-written summary is lost.

That helper is a Claude Code subagent, and it gets further chances. When a subagent's cut-off response contains text but no tool calls, Claude Code prompts the subagent to continue. This holds whether the session is interactive or non-interactive. The notice `The response above may be incomplete` becomes the subagent's last message only once those continuations are used up.

The condition matters: the prompt to continue applies to cut-off responses without tool calls. The version matters too. Before v2.1.257, a subagent showed the notice on the first cut-off, so on an older installation the summary stopped there.